Priya maintains an internal ticket API, and she wrote a rule that stops agent sessions from sending it `DELETE` requests. Then she remembered that the API also honors a header naming the method, so a `POST` could still delete a ticket.

Her rule lives in a request hook for Claude Code's self-hosted Agent Proxy, the executable named `request` that can block or answer a request before Anthropic checks it. A server can route on the method or path named in a header such as `X-HTTP-Method-Override` or `X-Original-URL`. When a hook rule matches on method or path, or a Claude Tag bundle has method or path limits, strip the override headers that the server honors. List them in `SELF_HOSTED_AGENT_PROXY_STRIP_HEADERS`, in the proxy's systemd service file or pod spec, and restart the proxy. An example value:

```
X-HTTP-Method*,X-Method-Override,X-Original-*,X-Rewrite-URL
```